**Delays, cancellations, rebooking and compensation**

When a booked trip is delayed or cancelled, the traveller needs to find out, see alternatives and learn what compensation applies. One plugin in the Claude marketplace says it covers these needs by monitoring delays and cancellations, sending options for rebooking and checking compensation. That plugin is LetsFG, which also searches for and books flights and hotels.